**Blocked as the read-only setting for the Microsoft 365 connector**

**Blocked** is the per-tool limit that prevents Claude from using a Microsoft 365 connector tool for any member. Applied to every write tool (the tools that change content, such as by sending email or editing files), it keeps Claude read-only. The setting is made tool by tool on Team and Enterprise plans, so write tools added to the connector later must be set to **Blocked** as well.